**Is the Claude apps gateway out yet, and who is it meant for?**

Yes, Anthropic's changelog on claude.com announced that the Claude apps gateway is now available. The entry is titled "Manage Claude Code deployments on your cloud provider with the Claude apps gateway". It is filed under the department "IT and admins" and the account type "API". The announcement describes the gateway as a self-hosted control plane for running Claude Code on Amazon Bedrock, Google Cloud, or Microsoft Foundry, and its summary names SSO login, central policy, role-based access, and per-user cost tracking as what the gateway adds.